**Q: What is supposed to go in each cell of the sensitivity tables when Claude builds a valuation with the dcf-model skill?**

A live formula, in every cell. The dcf-model skill, part of Anthropic's financial-services GitHub repository, instructs Claude to populate each sensitivity cell with a formula that recalculates the full discounted cash flow (DCF) valuation for that cell's particular combination of assumptions. In a WACC versus terminal growth table, for example, a cell takes its discount rate from the row header and its growth rate from the column header, then recomputes the implied share price. The skill rules out three substitutes: approximation formulas, placeholder notes telling the user to finish the job, and cells left blank. It counts empty cells as an incomplete deliverable.